**Setting the forward proxy for an MCP tunnel on Docker Compose**

*First time doing this! Our Claude Enterprise MCP tunnel runs on Docker Compose. Which services need to know about our network's HTTP proxy?*

Two services in `docker-compose.yaml` need it. Each gets an `HTTPS_PROXY` line under `environment`:

```yaml
environment:
  HTTPS_PROXY: http://proxy.example.corp:3128
```

The `tunnel-client` service has an `environment` key already, so put the line under that one. The `setup` service has none, so create the key and add the line there.

One exception applies: if you removed the `setup` service because you use your own server certificate, skip it and edit only `tunnel-client`.